**Custom connectors as a testing tool**

A custom connector, meaning a remote MCP server added to Claude by URL, also gives developers a way to test their own work. A developer building a remote MCP server for Claude can add that server as a custom connector and then exercise its auth flow. If the connection fails, two messages to diagnose are "Couldn't reach the MCP server" and "Authorization with the MCP server failed".